**Q: I'm a developer using Claude Code on Google Cloud, and my company gave me a spend cap. Will I get any heads-up before I hit it, and what happens when I do?**

You will, when Claude Code is used with the Claude apps gateway, the self-hosted service that runs between Claude Code and Claude on Google Cloud. Claude Code warns you in the CLI as you approach the cap, first past 75% and again past 95%. Those warnings are aimed at developers, whereas Google Cloud Billing alerts are meant for admins. Once you reach the cap, the gateway returns 429 until the period resets or an admin raises the cap.